"Which firewall ports do you need opened?" a network engineer at an elevator-maintenance company asks. The developer is giving a Claude agent access to the internal fault-log server, which speaks Model Context Protocol (MCP), and assumed some inbound rule was unavoidable.

None is needed for the server. In Claude Managed Agents (beta), when a self-hosted sandbox worker acts as the MCP client and the server's tools are declared as custom tools (tools the company's own code runs), the server requires no inbound connectivity from outside the network.

A closed port does not mean that nothing leaves. Anthropic still receives three things: the tool definitions declared on the agent, the input of each call (an elevator ID, for example), and the result the worker posts back, such as the fault history returned for that elevator.